Looking for a query option along the lines of "only people above 80 percent of their allowance", a developer at an energy utility comes up empty. She wants a daily watch list of Claude Enterprise members who are about to run out.

The Spend Limits API has no server-side filter for this ratio, so the calculation belongs in her code. Read rows from `GET /v1/organizations/spend_limits/effective`, which return the cap as `amount` next to `period_to_date_spend`. For each member with a positive cap, compute `period_to_date_spend / amount` and flag results at or above the chosen threshold, for example 80 percent. A `"0"` cap (included usage only) goes on the list as already at-limit. A `null` cap means unlimited and gives nothing to divide by.

An Enterprise Admin API key with `read:spend_limits` is required, and only Claude Enterprise organizations, not Claude Platform (Claude Console) ones, have the API.